**`anthropic-efs-transcripts-removal`**

`anthropic-efs-transcripts-removal` is one of the source identities (values of `aws:SourceIdentity`) recognized by the transcripts role's policy in the Enterprise Frontier Safeguards (EFS) Terraform file for a customer-held Amazon S3 bucket on Claude Platform. It unlocks two S3 actions across `transcripts/*`: `s3:ListBucketVersions` and `s3:DeleteObjectVersion`. No statement in the role's policy grants `s3:GetObject`, to this identity or any other.

```hcl
{
  Sid       = "TranscriptsRemovalDeletesVersions"
  Effect    = "Allow"
  Action    = "s3:DeleteObjectVersion"
  Resource  = "${local.bucket_arn}/transcripts/*"
  Condition = { StringEquals = { "aws:SourceIdentity" = "anthropic-efs-transcripts-removal" } }
},
```